**Incident review: a redirect that silenced key alerts**

*This example involves organization webhooks, in beta on the Claude API. An organization webhook endpoint is a URL where Anthropic sends events about an organization.*

**What happened.** A team subscribed an endpoint to `external_key.failed` and `external_key.recovered`, the events about its customer-managed encryption keys. A routing change on the team's web server then made that path answer with a `301`. Nobody noticed for days.

**Cause.** A `3xx` response is one of three conditions under which Anthropic disables an endpoint automatically. The other two are a URL that resolves to a non-public IP address and deliveries that keep failing. While an endpoint is disabled, its events are skipped, and they are not sent later.

**Why no alert fired.** Anthropic gives no notice when it disables an endpoint, skips an event for a disabled endpoint, or drops an event.

**Recovery.** After removing the redirect, an engineer sent an Admin API update, which works even when Anthropic did the disabling:

```http
POST /v1/organizations/webhooks/{webhook_endpoint_id}
anthropic-beta: webhooks-2026-10-07

{"state": "enabled"}
```

Since the skipped events were gone, the engineer listed the organization's customer-managed keys and validated each one. Every validation returned `success`. No event had been received for those keys and Messages API requests were not failing, so no further checks were needed.

**Action items.**

1. Schedule a catch-up check at a regular interval, such as once a day.
2. Run the same check after any outage of the receiver, after turning an endpoint back on, and when event types are first added to an endpoint.